Scripts for a genealogy site's family-tree importer often depend on third-party libraries. The developer wants the assistant that writes those scripts to be able to fetch such libraries in its workspace, while still choosing the restricted kind of network setup.

In Claude Managed Agents (beta), this is set on the environment, the configuration of the sandbox where an agent runs. Choosing `limited` networking and setting `allow_package_managers` to true lets code in the sandbox reach public package registries and code hosts. In Python:

```python
from anthropic import Anthropic

client = Anthropic()

environment = client.beta.environments.create(
    name="importer-env",
    config={
        "type": "cloud",
        "networking": {"type": "limited", "allow_package_managers": True},
    },
)
```

One caution applies. Under `limited` networking, web search and web fetch follow the `allowed_hosts` list, and this configuration lists no hosts, so those two tools return no pages or search results.